**Which providers give Claude Code built-in web search**

On Amazon Bedrock, Claude Code has no built-in web search. Google Cloud's Agent Platform supports it with a model condition: Opus 4, Sonnet 4, Haiku 4.5, or a later model. Microsoft Foundry, Claude Models on Google Cloud (Anthropic managed), Claude Platform on AWS, and the Claude API all offer it. The tool whose availability follows this pattern is WebSearch.